**Will Claude hold off on deploying until my approval call returns?**

So here's my setup on the Claude Messages API: an approval tool that I answer with `status: "running"`, plus a deploy tool. I assume Claude reads the approval result first and deploys only if it passed?

Don't count on it. With async tools, supported by Claude Opus 4.8 and newer models, Claude keeps working while a call runs. It can therefore call a risky tool, such as a deploy or a payment, before the approval or check has passed. Where a step depends on one of those, put the gate in your own code: have your deploy handler confirm from your application's own state that approval was granted before it acts. Claude's reading of a tool result shouldn't be what enforces the order.